`autoModeRules` and `sshHostSandboxUnavailable` (Beta), both added in Claude Desktop v6.28899.2 on 2026-11-19, belonged in the served settings wherever a configuration server or the Admin Console sends an organization's settings. The release notes explained that in a device profile these keys are dropped once the served settings apply. Older versions of the app skip a key they do not know in served settings or in a local configuration file, and they apply the rest.